**Three keys shown, two keys read**

Only two of the three settings in the plugin-dev toolkit's sample hook configuration are used by the script published alongside it. That Claude Code hook script queries the boolean `strictMode` and the number `maxFileSize`:

```bash
strict_mode=$(jq -r '.strictMode // false' "$CONFIG_FILE")
max_file_size=$(jq -r '.maxFileSize // 1000000' "$CONFIG_FILE")
```

The third key, the path array `"allowedPaths": ["/tmp", "/home/user/projects"]`, has no matching lookup in the script. The sample sets `strictMode` to `true` and `maxFileSize` to `500000`. All three keys live in `.claude/my-plugin.local.json`, the example file for Configuration-Driven Hooks in the hook-development reference.